**Worked example: a weekly AI and fintech digest with the S&P Global funding-digest skill**

One of the example prompts for the funding-digest skill, in the S&P Global plugin of the anthropics/financial-services repository, is "Give me a weekly deal flow digest for AI and fintech". Others include "Summarize this week's funding in biotech" and "Quick deal flow slide for climate tech this month". The walk-through below follows the first prompt through some hypothetical snags.

Suppose the two sectors together cover more than 100 companies. The skill's rule for multi-sector digests of that size is to batch all API calls in groups of 15–20 and to favor depth on notable deals over completeness on minor ones. Suppose also that competitor expansion from the fintech seed companies yields very few names. The seeds may be too niche, so Claude adds 2–3 better-known companies and expands again.

A lookup for Together AI returns nothing. Claude checks `get_info_from_identifiers`, and when that fails it tries the alias from `references/sector-seeds.md` or the `company_id`. The legal name in this case is "Together Computer, Inc."

Imagine the week produced nine notable deals. The table holds the six largest by deal size, and the footnote template "+N additional deals not shown." becomes "+3 additional deals not shown." If one deal's `transaction_id` fails to yield a valid Capital IQ URL, that row goes without a link cell.

To finish, Claude copies the `.pptx` to `/mnt/user-data/outputs/`, shares it through `present_files`, and writes two or three sentences. They follow the pattern "Your digest covers X rounds totaling $Y raised across [sectors].", single out the most notable deal with its valuation, and mention any down rounds or valuation compression.